**Which keys a usage panel can count on**

Wen is designing a sidebar that breaks a session's token use into labeled, colored bars. He has wrapped every lookup in `try`/`except` because he doesn't know which values are always there.

In the Python Agent SDK, `ClaudeSDKClient.get_context_usage()` returns a `ContextUsageResponse` with eleven required keys: `categories`, `totalTokens`, `maxTokens`, `rawMaxTokens`, `percentage`, `model`, `isAutoCompactEnabled`, `memoryFiles`, `mcpTools`, `agents` and `gridRows`. Wen can index those without guards.

For the bars, he uses `categories`, a list of `ContextUsageCategory` entries. Each entry carries `name`, `tokens` and `color`, along with an optional `isDeferred` flag.

```python
def bars(usage):
    print(usage["model"], usage["percentage"])
    for c in usage["categories"]:
        print(c["name"], c["tokens"], c["color"], c.get("isDeferred"))
```

Within a category, only `isDeferred` may be missing.